The scope of a permission policy in Claude Managed Agents (beta) is the model's call to a tool: the policy settles whether that call runs. It has no hold on other code on a self-hosted worker's host, which can go straight to a custom tool's code or credentials without making such a call. This limit shapes deployment. When a custom tool needs the `always_ask` or `auto` policy, serve it from a process that the sandbox cannot reach.